**Q: I assumed a Zoom Server-to-Server token response comes with a refresh token, the same as the user flow. Is that so?**

Not in the samples given by the Zoom plugin's Authentication Guide (`partner-built/zoom-plugin` in Anthropic's `knowledge-work-plugins` repository). Its Server-to-Server OAuth response has four fields:

```json
{
  "access_token": "eyJhbGciOiJIUzI1NiJ9...",
  "token_type": "bearer",
  "expires_in": 3600,
  "scope": "meeting:read meeting:write user:read"
}
```

Here `token_type` is "bearer", `expires_in` is 3600 seconds, and `scope` is one string of scopes separated by spaces. The `refresh_token` field appears in the guide's User OAuth 2.0 response, returned when an app exchanges an authorization code for a token. That response carries the same four fields plus `refresh_token`.